**Which model should sit on top when Sonnet does the legwork? Opus, Fable 5.1, Fable 5.2?**

With Claude Sonnet 5.5 subagents, the choice barely moved the score on Anthropic's internal defect-search benchmark, which ran on Claude Managed Agents with the orchestrator at `high` effort. A Claude Opus 5.5 orchestrator produced mean F1 0.831 at $139 USD per run, Claude Fable 5.1 produced 0.825 at $172 USD, and Claude Fable 5.2 produced 0.833 at $165 USD. Claude Fable 5.2's 0.2-point edge over Claude Opus 5.5 cost 19% more, and its 95% interval (1.3 lower to 1.7 higher) includes zero. Claude Opus 5.5 was the cheapest of the three orchestrators in this test.